Two trucking firms try to connect their Claude organizations to a fleet-maintenance log so that they pay for its AI usage. The first can't complete the connection at all. The second connects without trouble, yet every request charged to it is refused.

Both outcomes match how Linked billing, the beta Claude Platform OAuth feature that bills Claude API requests to a customer, treats ineligible organizations. An organization that has only a Claude subscription can't link your app. An organization billed through a cloud marketplace (AWS, Google Cloud, or Azure) is refused at one of two points: when it tries to link, or on every request that you bill to it. A completed link is therefore no proof that such an organization can be billed.

The developer should ask each firm how it pays for Claude, and send an ineligible firm's requests with `bill_to` set to `self` or with no `billing_policy`.